The problem statement reaches the run directory unaltered under the solo skill of Anthropic's math-proof plugin: a problem file is copied byte for byte using `cp`, and problem text typed after the command is saved with no additions, deletions or rewording. The result, `problem.md`, serves as the authoritative version. Beside it, a `/math-proof:solo` run maintains `notes.md` for Claude's working notes and `proof.md` as the final deliverable.